Some of the tools in Tomasz's logistics agent take a long time to finish, and he has wrapped them in a home-made "check back later" loop. He also runs agents on Claude Managed Agents and wants to set permissions on the custom tools he wrote for them.

Both needs point to version 1.19.0 (2026-12-09) of the Anthropic TypeScript SDK, which added async tools. That addition brought three names to look for:

- `status` on tool results
- the `wait_20261101` tool
- `capabilities.async_tools`

In the same release, Claude Managed Agents gained two fields. `async_tools` was added on sessions and on deployments, and `permission_policy` was added on custom tools. Tomasz's first step is to upgrade the SDK to 1.19.0 or later. He then works with `async_tools` on his sessions or deployments and with `permission_policy` on each custom tool.